After four prompts of refactoring, a game developer named Tobias notices that a sprite loader broke. He suspects the second request caused it, but the combined changes run to hundreds of lines.

The Claude Code diff dialog, which `/diff` opens in the classic renderer, can isolate one request. Once Claude has edited files, a `source` picker appears above the file list. It offers one turn view for each prompt that led Claude to edit files, labeled `T1`, `T2`, and so on. A prompt that produced no edits gets no turn view. Choosing a turn view shows only that turn's edits, and `Current` takes Tobias back to the working tree.

Turn views are built from Claude's file edits, not from git. A change that Claude made through a shell command therefore appears only under `Current`.